Sofia maintains a comic-script drafting tool that logs each request to Claude through a function attached to its Python client. She wants to try `claude-fable-5-2` and `claude-mythos-preview`, and she asks whether that function is supported with them.

Her function is Anthropic SDK middleware, code that the SDK runs before the HTTP client sends a request and after it receives the response. The supported models include these from the Fable and Mythos families:

- Fable: `claude-fable-5-2`, `claude-fable-5-1` and `claude-fable-5`
- Mythos: `claude-mythos-5-2`, `claude-mythos-5-1`, `claude-mythos-5` and `claude-mythos-preview`

Both of her candidates are listed. The middleware is registered on the client, as in `Anthropic(middleware=[logging_middleware])`, where `logging_middleware` is her function. The model is named separately, in the `model` argument of `messages.create`.